Sofia has a finished Dockerfile but doesn't want to look up a version number by hand, and she needs an exact image reference to give Kubernetes.

She is building Anthropic's example image for the self-hosted Agent Proxy (public beta), the proxy that Claude Code runners register through. In the Dockerfile's folder, this command builds from Claude Code's `latest` channel, with her image registry as `<your-registry>`:

```bash
docker build --pull --no-cache --platform linux/amd64 \
  --build-arg CLAUDE_CODE_VERSION="$(curl -fsSL https://downloads.claude.ai/claude-code-releases/latest)" \
  -t <your-registry>/agent-proxy:latest .
```

If her nodes are Arm, two values change: `linux/arm64` in the build command, and `linux-arm64` in the Dockerfile's download URL.

Next she pushes the image with `docker push` and copies the `sha256:` digest from the last line of the output. The Deployment manifest uses that digest, since the proxy's images must be pinned by digest to run in a pod.